Last spring a city planner wrote a set of reusable instructions for drafting zoning memos. The memo format has since changed, and she wants Claude to stop using the old version for now, and perhaps get rid of it entirely later. She uses Claude Desktop in Claude for Government.

Those saved instructions are a skill, and the place to manage them is **Plugins > Skills** (on earlier versions of Claude Desktop, **Customize > Skills**). The page shows her skills, and she can switch the ones she created or uploaded on or off, so turning the memo skill off covers the first goal. When she decides it is obsolete, she opens the skill and deletes it. The on/off control and deletion apply to skills she created or uploaded herself.